**Getting a grant from the enterprise IdP for an MCP Authorization Server**

To turn a corporate login into something an MCP Authorization Server will accept, a Model Context Protocol (MCP) client calls the token endpoint of the enterprise identity provider (IdP) with an RFC 8693 Token Exchange request. It puts the issuer identifier of that MCP Authorization Server in `audience`, and it sets `requested_token_type` to `urn:ietf:params:oauth:token-type:id-jag`. If its policy allows access, the IdP answers with an Identity Assertion JWT Authorization Grant, abbreviated ID-JAG, the grant used by the Enterprise-Managed Authorization extension.